Bling MCP covers inventory management as one of its key capabilities. Through this Claude marketplace plugin, which connects a Bling ERP account to Claude, users can check real-time stock balances across warehouses and identify items that are near stockout, meaning close to running out. Its tool list includes two entries for stock:

```
getStockBalance
createStock
```